**In `anthropic_beta_bedrock_agent`, I assume the web search location's `country` is a two-letter code and not a full country name. Is that correct, and what else is in that block?**

Correct: `country` is a two-letter ISO 3166-1 country code in uppercase. It belongs to `tools.agent_toolset_20260401.configs.web_search.user_location`, the approximate user location for search result localization, in the Anthropic Terraform provider's data source for a Managed Agents agent on Amazon Bedrock. Three other attributes sit beside it. `city` holds a city name, `region` holds a region or state name, and `timezone` holds an IANA timezone identifier such as "America/Los_Angeles". All four are strings, and all four are read-only.